Three shell functions are on the to-do list of a developer who runs agents against an escape-room booking system: one that starts a run with a spending ceiling, one that adjusts it and one that lifts it. He has no SDK and wonders which HTTP verb each needs.

With session budgets in Claude Managed Agents (beta header `anthropic-beta: managed-agents-2026-04-01`), the verb is POST all three times:

- **Set:** `POST /v1/sessions` with a `budget` object. Creation is the only moment a cap can be added.
- **Change:** `POST /v1/sessions/$SESSION_ID` with a new `budget` object. The new cap must exceed the list cost that the session has consumed.
- **Remove:** `POST /v1/sessions/$SESSION_ID` with the body `{ "budget": null }`. This is one-way, and the budget can never be re-added.

The object for setting and changing looks like this, with `amount` in cents ($40.00 here):

```json
"budget": { "type": "limit", "max_list_cost": { "amount": "4000", "currency": "USD" } }
```